**Q: I never set effort in my Claude Fable 5.2 requests. Am I quietly getting some weak setting?**

You're getting `high`, which is the API default for Claude Fable 5.2 and also the recommended place to start. Most of the model's gain in capability is already present at that level, so an unset effort isn't holding you back from the bulk of it.

Effort is the parameter that controls thinking depth, and on Claude Fable 5.2 adaptive thinking is always on. The model supports all five levels: `low`, `medium`, `high`, `xhigh`, and `max`. That leaves two levels below the default and two above it. Run your workload at `high` first and use those results as the baseline before trying another level.